Amateur astronomers run a command-line stargazing planner, written in Go, in which Claude consults a sky chart tool before describing tonight's best targets. Its developer wants the description to appear in the terminal as it is produced, and was about to drop the automatic tool loop to get that.

Dropping it is unnecessary. The tool runner in the Claude API's Go SDK, a beta feature that handles the tool use loop automatically, comes in a streaming variant. Two names differ from the non-streaming form:

- The runner is created with `NewToolRunnerStreaming()`, where the non-streaming one comes from `client.Beta.Messages.NewToolRunner`.
- It is iterated with `AllStreaming()`, where the non-streaming runner has `All()`, `NextMessage()` and `RunToCompletion()`.

With that pair, the planner streams its output and still leaves the looping over sky chart calls to the SDK.